Before stepping away from a Claude Code session for a long while, it is much cheaper to summarize the conversation than to do so on returning. Writing a summary is inexpensive only while the old history is still held in the prompt cache, the server's stored state for the start of a request. The summary then takes the place of the full conversation, so none of the conversation matches the cache afterwards; the system prompt ahead of it is unaffected. The command that performs this replacement is `/compact`.